"Is court 3 free at six?" a member asks a tennis club's booking bot. The developer has given Claude a function that checks availability, but the app displays whatever comes back and waits for the member, so the schedule is never consulted.

A Claude Messages API response with `stop_reason: "tool_use"` means that Claude is calling a tool. The application should run the tool and return its result. The call arrives as a `tool_use` block with an `id`, a `name` and an `input`; the reply is a user message holding a `tool_result` with the matching ID and no text after it:

```json
{
  "role": "user",
  "content": [
    {"type": "tool_result", "tool_use_id": "toolu_123", "content": "Court 3 is free at 18:00"}
  ]
}
```

A server tool call that still lacks its result block completes in a later response. With Resumable Messages (beta) enabled, follow that feature's steps for `tool_use` instead.